The thinking summary, a summary of the reasoning Claude does before answering, is written at no charge on the Claude API. Its length also plays no part in billing. Charges follow the full thinking instead: those tokens are billed as output when Claude generates them. If the thinking block stays in the context on a later turn, it counts as input at the length of the full thinking.